**Q: I'm new to agent security. If Claude Cowork does something on an employee's behalf, who is accountable, and how should I picture the threat model?**

Anthropic Deputy CISO Jason Clinton describes an agentic identity spectrum in "Zero risk isn't the job: a CISO's guide to agentic AI." One end holds single-purpose service accounts with no human identity attached, and the other holds agents working under a human's credentials. Claude Cowork, a personal agent harness, sits at the human operator end. An employee at a keyboard is accountable for the outcome, and the agent acts on that person's behalf in systems they authorized, increasingly while running in the cloud. Clinton calls the threat model straightforward because the agent is essentially Claude Code running either locally or inside a hosted interface.